The Claude Tag Sentry connector authenticates to Sentry with a credential that belongs to Claude, not with a person's credential. When Claude pulls errors or stack traces into a thread, it uses that credential of its own. The recommended form is an internal-integration token created in Sentry, whose API key goes into the "Claude's auth token" field of the connect form.